**Q: I'm new to this. When I started the corporate-legal setup, I got a heads-up that the plugin "may be project-scoped." What does that mean, and what should I do?**

The warning comes from the install scope check in the cold-start-interview skill of Anthropic's claude-for-legal repository. If the working directory is inside a project rather than your home directory, Claude is told to warn once that the plugin may be project-scoped, which means it can read files only in that directory. You are asked to confirm one of two choices before proceeding. You can continue with project scope and move the files you need into that folder, or you can pause and reinstall user-scoped as QUICKSTART.md describes. The check is skipped silently when the working directory is your home directory.